A junior programmer is asked to replace one method call everywhere it appears. Her script starts small, then keeps growing as she finds new spellings of the same call. She asks her mentor whether she is doing something wrong.

Her mentor points to Spotify's experience. On Office Hours, Spotify's Niklas Gustavsson explained why deterministic migration scripts, which apply fixed rules to change code, become complicated. Even switching out one API method is hard when it can be called in five different ways, for example in a lambda, depending on what the code looks like. Boris Cherny, creator of Claude Code, added that if the API is aliased to a variable, the script needs variable and state tracking. Gustavsson said each Spotify migration script turned into thousands of lines taking care of every edge case, which inspired Spotify to try LLMs on the problem.